Claude Code's `--worktree` flag, which starts a session in a separate git working directory, can take a pull request or merge request as its argument. Three forms work: the number prefixed with `#`, a GitHub pull request URL, or a GitLab merge request URL such as `https://gitlab.com/group/repo/-/merge_requests/123`.

```bash
claude --worktree "#1234"
```

Claude Code fetches the head commit of that change from `origin` and places the new worktree at `.claude/worktrees/pr-<number>`.